**`as_query_engine(similarity_top_k=3)` in the Claude Cookbook LlamaIndex RAG notebook**

`as_query_engine` is the method that the Claude Cookbook notebook "RAG pipeline with LlamaIndex" (Python, March 1, 2024) calls on its vector index to create a query engine, the object that later receives questions. The notebook passes one argument, `similarity_top_k=3`. This is the fifth step of its retrieval-augmented generation (RAG) pipeline with Claude Opus 5.5, coming between indexing and querying.

```python
index = VectorStoreIndex.from_documents(documents)
query_engine = index.as_query_engine(similarity_top_k=3)
```